**Q: My call to the Claude API's Messages endpoint failed with a 400. Is there something machine-readable I can check to learn exactly what went wrong, or do I have to parse the message text?**

You don't need to parse prose. When `POST /v1/messages` (Create a Message) fails with one of its specific errors, the code appears in the response body as the value of `error.details.error_code`. The path to it looks like this, with other fields omitted:

```json
{"error": {"details": {"error_code": "inference_geo_required"}}}
```

Many different codes share HTTP status 400, so the code tells you far more than the status does. Keep a fallback branch too, because this endpoint, like any method of the Claude API, can also return the general HTTP errors.